Some links embed an API key or a password, and the web fetch tool on Claude Platform treats them with an extra check. The tool looks for that credential in the system prompt or in a user message's text, and it ignores a credential that surfaced only in a tool result. To retrieve such a link, place the URL in a user message. Without a qualifying appearance, the fetch is refused with the `url_not_allowed` error code.